Once an AI security server has answered an Inference hooks request, Anthropic will not send that exchange again. Only a failed connection attempt earns another try, exactly one, following a 100ms pause. Developers building this verdict service for a Claude Enterprise organization can expect the repeat to bear an identical signature and an identical delivery identifier in `webhook-id`, and to fit inside the timeout budget already running. This connection-failure retry is the only retry in the protocol.